"There's no rule against that host in our setup," says a developer at a commercial greenhouse, whose secret for an irrigation vendor was refused with `credential_host_restricted` (`400`). She has checked only her own Bundle.

In the Claude Tag API (beta, Claude Enterprise organizations only), the "network rule" in that message is a domain entry, and it can be in any Bundle, even one attached somewhere else. A complete search goes like this:

1. List the Bundles and read each one's domain entries.
2. Look for a block entry matching the host or the token endpoint. Entries that block only some methods or paths count, and entries that require approval appear as block entries.
3. If nothing matches, look in claude.ai, since the API doesn't list Bundles that Claude Tag manages.
4. If it isn't there either, ask the Anthropic account team.